**Questions and answers on the Binder Gauntlet screen**

Binder Gauntlet, in Anthropic's anthropics/life-sciences repository, generates de novo miniprotein binder designs and screens them with structure-prediction programs. The answers follow its guide.

*Why is one predictor not enough?*
A panel screened on a single predictor takes on that predictor's blind spots. In a good run, as `rubric.md` defines it, every kept design passed at least two predictors and a check that the programs agree on the pose, with numbers reported per design and per predictor.

*How well did a multi-program screen do in testing?*
The results in `backtests.md` are mixed. On PD-L1, a three-program screen found natural and engineered PD-1 and held all thirteen public negatives below 0.25. Of the four marketed anti-PD-L1 antibodies tested, it missed the binding domains of three, and it could not distinguish a micromolar partner from a picomolar one. Designed helical miniproteins should be expected to outscore real binders on this screen because of how they are built.

*What shows that the checks influenced the run?*
The dossier's "set aside" section has entries. The report records candidates that Claude dropped or redesigned partway through for an interface liability, a hydrophobic free face, a self-association hit or a failed monomer refold. A dossier written only after the final pick should disclose that timing.

*Do thirty designs mean thirty independent chances?*
They do not if they share a backbone: "Thirty sequences on one backbone are one bet, not thirty." The report should say how structural variety was measured.

*Could a design be a copy?*
No design should share long stretches of sequence with the target, its natural partners or a binder in the supplied structures or controls. The wider novelty search is a hand check.